New customers of a map tile provider ask the same first question in its community chat: "How do I authenticate?" The provider's Go bot can find the right documentation passage, and the developer wants one request that delivers passage and question together.

A single user message holds both. With the Anthropic Go SDK, the passage goes first as a Claude API `search_result` block, the type for an application's own retrieved text, and the question follows as a text block. This request uses Claude Opus 5.6:

```go
response, err := client.Messages.New(context.Background(), anthropic.MessageNewParams{
    Model:     "claude-opus-5-6",
    MaxTokens: 16000,
    Messages: []anthropic.MessageParam{
        anthropic.NewUserMessage(
            anthropic.ContentBlockParamUnion{OfSearchResult: &anthropic.SearchResultBlockParam{
                Source:    "https://docs.example.com/auth",
                Title:     "Authentication",
                Content:   []anthropic.TextBlockParam{{Text: "Send the API key in the Authorization header."}},
                Citations: anthropic.CitationsConfigParam{Enabled: anthropic.Bool(true)},
            }},
            anthropic.NewTextBlock("How do I authenticate?"),
        ),
    },
})
```

After checking `err`, the bot finds the cited text on each `TextBlock`'s `Citations` in `response.Content`.